**Four misconceptions about streamed tool input in the Claude TypeScript SDK**

The beta tool runner, `client.beta.messages.toolRunner({...})`, can stream its turns with `stream: true`. A tool call appears as a `tool_use` content block whose input is JSON. Several assumptions about that input turn out to be wrong.

**"A tool call arrives as one event."** Like a text block, a `tool_use` block spans three event types. `content_block_start` opens it, `content_block_delta` delivers each token or chunk, and `content_block_stop` fires when the block finishes. A block can therefore begin without ever completing.

**"If the input parsed, it is well formed."** The SDK's parser for streamed tool input is tolerant. Input with a missing field, or with a field of the wrong type, can get past it. What catches such input before the tool executes is the Zod validation that `betaZodTool` provides.

**"Every tool with a schema is validated."** The two helpers differ. For a `betaZodTool` tool, the runner tests the input against the Zod schema before it calls `run`. A tool made with `betaTool()` and a JSON Schema is not validated at runtime, so its `run` function has to do that checking. A calendar tool built with `betaTool()`, for example, should confirm inside `run` that its date field is present and has the expected type.

**"Broken JSON can be reported back as a tool error."** When the JSON cannot be parsed at all, the `for await` loop over the runner rejects. An `is_error` tool result has to refer to a `tool_use_id`, and none is available because the `tool_use` block never completed. The way forward is to catch the rejection, rethrow API errors, and re-issue the turn with a new runner built from `runner.params`, under a cap on consecutive failures.